A beekeeping cooperative's hive-inspection logger passes a long list of credential settings into its Claude client at startup, and the developer wants the code to carry none of them. The platform it runs on already writes a signed identity token (a JWT) to disk.

Workload Identity Federation (WIF) fits: the Anthropic SDK exchanges that JWT for a short-lived token using only environment variables, with no constructor arguments. Three pieces must all be present: the federation rule's `fdrl_...` ID, the organization's UUID, and the JWT, supplied either as a file path or as a string in `ANTHROPIC_IDENTITY_TOKEN`.

```bash
export ANTHROPIC_FEDERATION_RULE_ID="fdrl_..."
export ANTHROPIC_ORGANIZATION_ID="<UUID>"
export ANTHROPIC_IDENTITY_TOKEN_FILE="/var/run/secrets/anthropic.com/token"
```

Leave out any one of the three and this direct environment-variable path does not activate. The UUID appears on the Organization page in the Claude Console.